`prev_page` is a Claude API response field holding the cursor for the previous page of results, or `null` on the first page. A single endpoint returns it: `GET /v1/sessions`, part of the beta Sessions API. The auto-pagination in the Claude client SDKs moves forward only. Going back a page is therefore a manual step: read `prev_page` from the response and pass it as the `page` parameter.